Each repository-and-folder pair can have just one submission per organization in Anthropic's directory. Two different plugin folders in the same GitHub repository get a submission each, but a single folder can't be submitted twice by the same organization. If your organization began submitting a plugin earlier and you want to pick up where it stopped, go to the developer portal at claude.ai/directory/manage and find the existing entry under **Submissions**.